Half an answer may already exist by the time a Claude request is refused. Sending that partial response along with the retry adds it to the bill as normal input, yet the fallback model then produces only what is left, and finished server tools incur no second charge. For that reason, continuing when possible is one of the spend controls for fallback credit, the Claude Platform beta that uses the header `fallback-credit-2026-07-01`.